# How to Set Up a C++/CLI Wrapper Project

These steps come from the UI Integration Guide for Zoom Video SDK Windows in the Zoom plugin of Anthropic's knowledge-work-plugins repository. They produce a C++/CLI wrapper, a library through which C# code reaches native C++ code.

**Step 1: Confirm that a wrapper is the right tool.** The guide prescribes C++/CLI when a C# app uses a native C++ library. A C library can be called through P/Invoke, which is simpler and needs no wrapper, and a COM library is reached through COM Interop. In the opposite direction, a C++ app that uses a .NET library relies on Reverse P/Invoke or COM.

**Step 2: Create the project.** In Visual Studio, open New Project and pick "CLR Class Library (.NET Framework)". Alternatively, add `/clr` to an existing C++ project.

**Step 3: Set the project properties.**

```
Configuration Properties → General:
- Common Language Runtime Support: /clr
- .NET Target Framework: v4.8

C/C++ → General:
- Additional Include Directories: path\to\native\sdk\include

Linker → General:
- Additional Library Directories: path\to\native\sdk\lib

Linker → Input:
- Additional Dependencies: native_sdk.lib
```

The two paths and `native_sdk.lib` stand for the include folder, lib folder and `.lib` file of the native SDK being wrapped.

**Step 4: Lay out the files.** The template folder, `MyWrapper/`, holds four files:

1. `MyWrapper.h` defines the managed ref class.
2. `MyWrapper.cpp` contains the implementation.
3. `NativeCallbacks.h` holds native callback classes that use gcroot, the `gcroot<T^>` type through which native code keeps a reference to a managed object.
4. `Stdafx.h` is the precompiled header.